**Q: After a small prompt tweak, my Claude API agent makes one more tool call round per task. Seems minor, so can I ignore it?**

Measure it, because one round can be a large share of the bill. In one measured decomposition of cost on a benchmark eval, a single extra tool round added roughly a third of the per-case cost. In the same measurement, longer prompt text that triggered no action was nearly free when cached. That contrast makes tool rounds per task a better thing to watch after an edit than prompt length. The one-third figure comes from a single decomposition, so your share may be different. Compare cost per case before and after the tweak on your eval, and check whether the extra round bought any quality.